**Why the Google sign-in page returns after a configuration change**

Users who had already signed in to Claude Desktop on 3P can find the **Sign in with Google Cloud** page waiting at their next launch, with the stored Google refresh token cleared. In a deployment that uses in-app Google sign-in for Google Cloud's Agent Platform (formerly Vertex AI), this is the expected result of rolling out a different OAuth client ID, which is the value of `inferenceVertexOAuthClientId`.